# The geometry, detail and meaning of a click

Every click in Claude computer use passes through three stages: the application returns a screenshot, Claude picks a point in it, and the application maps that point to the real display. Errors fall into classes according to what was lost along the way.

**Geometry.** Claude's coordinates refer to pixels of the returned screenshot. Suppose a 1920x1080 screen is sent as 1280x720 and Claude picks (800, 400). The true position is (1200, 600), since the screen-to-screenshot ratio is 1.5. Clicking the unscaled point shifts every action the same way, which is the signature of this class. On macOS Retina displays the 2x device pixel ratio enters the calculation too.

**Detail.** A click in the correct neighborhood that misses its target points to a very small element, a 4K+ source that lost information in downscaling, or a stretched aspect ratio. The `zoom` member of `computer_toolset_20260801` shows Claude a region at full resolution, so it should stay enabled and implemented. Lower-DPI capture, cropping and proportional resizing also help. When accuracy is poor across the board, resolution is probably too low, and 1280x720 serves as a baseline.

**Meaning.** A click on an entirely different element usually traces to vague wording or similar-looking neighbors. Positional prompts such as "the blue Submit button in the bottom-right" and smaller steps are the remedy.

The model contributes as well. Among those using the beta `computer_20251124` tool, Claude Opus 4.6 is less mechanically precise than Claude Sonnet 4.6, which is also more robust to heavy downscaling. Claude Opus 4.7 closes much of that distance: its precision is roughly on par with Claude Sonnet 4.6, and a higher resolution limit reduces how far its screenshots must shrink.